`anthropic-java-core` holds the core logic of the Anthropic Java SDK and has no dependency on the OkHttp HTTP library. It exposes `AnthropicClient`, `AnthropicClientAsync` and their implementation classes, all able to work with any HTTP client. Its companion, `anthropic-java-client-okhttp`, does depend on OkHttp and is where `AnthropicOkHttpClient` and `AnthropicOkHttpClientAsync` come from.